**Q: Our Claude Desktop on 3P traffic goes through an LLM gateway. Why would the provider care if text from three turns ago is slightly different? Old turns are just history, right?**

On models with preserved thinking, old turns are more than history. The provider ties each thinking block that Claude produces to the `system`, `tools`, and `messages` content that came before it. Sessions in the Claude and Code tabs run on Claude Code, and they send the thinking blocks from earlier turns back in later requests. If the content that preceded one of those blocks has changed by the time it reaches the provider, the provider can reject the request. An edit to the system prompt, the tool list, or an earlier message can each break that link.